The `data_retention_exemption` feature needs checking alongside `programs.efs.status` for an end customer who gets zero data retention (ZDR) from a platform. If the status is `active` while this feature stays `inactive` for more than a few minutes, the platform stops ZDR. It leaves the eligibility mark in place, since removing the mark ends the customer's Enterprise Frontier Safeguards (EFS) approval.